# Four Wrong Assumptions About Claude Tag Domain Entries

Domain entries are the allow and block rules of a Bundle in the Claude Tag API, which is in beta and limited to Claude Enterprise organizations. Each assumption below leads to an entry that covers something other than what its author intended.

**"A wildcard includes the bare domain."** It doesn't. `*.example.com` reaches `api.example.com` and `eu.api.example.com`, at any depth, and skips `example.com`. The plain form `example.com` does the opposite and matches that single host. Covering both takes two items in `hosts`, each written with no scheme, port or path:

```json
{"match": {"hosts": ["example.com", "*.example.com"]}, "action": {"type": "block"}}
```

**"A block entry needs every field spelled out to be thorough."** The entry above is already as wide as it can be for those hosts. When a block entry is added without `ports`, `methods` or `path_patterns`, it applies to all ports, all methods and all paths.

**"Listing all seven methods equals blocking everything."** Spelling out `GET`, `HEAD`, `POST`, `PUT`, `PATCH`, `DELETE` and `OPTIONS` makes a block entry narrower than that default. The entry stops only what it lists, so a method outside the seven, such as `PROPFIND`, isn't blocked. To state full coverage explicitly, give `methods` the value `null`.

**"An allow entry can open anything it names."** In an environment that Anthropic hosts, three kinds of traffic stay out of reach whatever the allow entry says: HTTPS on a port other than 443, protocols that aren't HTTP (SSH is one), and private network addresses.